**Q: I'm poking around Anthropic's knowledge-work-plugins repo on GitHub. Does the bio-research plugin have anything on RNA velocity, and which Python packages would I need?**

It does. The scvi-tools skill in the bio-research plugin includes a reference file named `rna_velocity_velovi.md`, which covers RNA velocity analysis with veloVI. RNA velocity estimates the future state of cells from unspliced and spliced RNA, and the file describes veloVI as a deep learning approach that improves upon traditional velocity methods. The workflow uses four packages: `scvi`, `scvelo` imported as `scv`, `scanpy` imported as `sc`, and `numpy`. Its prerequisites block also prints two version numbers:

```python
import scvi
import scvelo as scv
import scanpy as sc
import numpy as np

print(f"scvi-tools version: {scvi.__version__}")
print(f"scvelo version: {scv.__version__}")
```